Seeing `reason: "organization_binding_mismatch"` on an entry in a response's `input_transformations` means that the API removed a thinking block before it reached the model. The block came from Claude Fable 5.2 or Claude Mythos 5.2 and was sent by an account that neither produced it nor is linked to the producing account. Such a request still succeeds. This rule is account-bound thinking, and the listing appears only with the `thinking-binding-controls-2026-08-01` beta header, on the Claude API and on Claude Models on Google Cloud (Google managed).